A travel-itinerary builder uses a quick model to keep waits short, and for complicated multi-city trips its developer bolted on a second step: the finished plan goes to a smarter model for critique, then back to the first for a rewrite. The guidance always arrives after the plan is already written.

Claude Platform's advisor tool fits this case. It pairs two models with distinct roles. The executor is the faster model, and the advisor is a higher-intelligence model that provides strategic guidance mid-generation. In this app, the quick model would be the executor and the smarter model the advisor, so direction on the trip's structure comes while the itinerary is still being generated.

The advisor tool is separate from the code execution tool, which lets Claude run Bash commands and manipulate files in a sandbox.